**I'm new to this repo and can't find a requirements.txt in the StockPilot workshop. How do I install things and get the agent going?**

There isn't one. The StockPilot workshop in anthropics/cwc-workshops is managed with `uv`, and its commands go through `uv run`. Dependencies come from `pyproject.toml`.

```bash
uv sync
uv run seed
uv run deploy starter
uv run stockpilot --agent starter "What's the stock for SKU-0042?"
```

The first line installs or syncs the dependencies. `uv run seed` regenerates the data. `uv run deploy starter` deploys the starter agent to Claude Managed Agents, and it is idempotent, so running it again is fine. The last line sends an ad-hoc prompt to the starter agent; replace the quoted text with your own question.